A team making a review tool for scientific journals wants Claude Fable 5.1 to put more work into figures with many small panels. They ask whether there is a way for the model to spend additional computation on the picture itself while it is answering.

There is: a tool that returns enlarged crops. When Claude Fable 5.1 has a tool that hands back a chosen region of an image, cropped and enlarged, the tool scales test-time compute with image tokens. Test-time compute is the computation used while the model works on a request, and here it grows through the cropped views that the model takes in. The same tool lets the model study particular details, such as one panel's error bars, in more depth. The team can start from the working definition in the crop tool recipe at https://platform.claude.com/cookbook/multimodal-crop-tool.